A dental office manager already pays for a phone-agent service and wants to change how it works without clicking through settings screens. She would rather explain what she needs in ordinary sentences and have the changes made for her.

Vapi MCP, a connector listed in the Claude marketplace, covers this. Its stated purpose is to build, test and manage Vapi voice AI agents from Claude. Once it is added with the "Add to Claude" button on its listing, Claude can work inside her Vapi account. She describes what she wants, and the connector gives Claude the means to build and run voice agents from that description. The work happens in her own Vapi account, so the agents she builds through Claude are the Vapi agents she manages there.